Anthropic's article "Eight trends defining how software gets built in 2026," dated January 21, 2026, looked back at 2025 before making a prediction. It said that in 2025, engineering teams discovered AI could handle entire implementation workflows, and it gave three examples: writing tests, debugging failures and navigating complex codebases. Anthropic then predicted that these capabilities would expand significantly in 2026.